Dependency manifests and lockfiles at the project root are part of an `anthropic` Python SDK upgrade, right alongside the code that calls the Claude API. The files to consider are `pyproject.toml`, `requirements*.txt`, `setup.py` or `setup.cfg`, `Pipfile`, `uv.lock` and `poetry.lock`. They count as in scope whenever any code beneath them does, and their `anthropic` entries are the pins that change in a move from 0.x to 1.x.